**I map each item of `enforcement_actions` on Claude Platform user profiles to enums. What defaults do `type`, `reason`, and `action` get?**

The `enforcement_actions` list holds the open restrictions and bans that Anthropic has placed on a user profile. Anthropic can add values to these fields, so each enum needs a fallback:

| Field | Treat an unrecognized value as |
| --- | --- |
| `type` | `restriction` |
| `reason` | `unspecified` |
| `action` | `null` |

The known `type` values are `restriction` and `ban`, so an unfamiliar type falls on the restriction side. `unspecified` is already one of the listed reasons. `action` describes what the end customer can do to clear the action, and `null` is its only listed value.